# Questions and answers on keyword searches in cowork-plugin-customizer

**Where are these search keywords defined?**
They are in `mcp-servers.md`, a reference file of the cowork-plugin-customizer skill. The skill is part of the cowork-plugin-management plugin in Anthropic's GitHub repository anthropics/knowledge-work-plugins. The file explains how to find and connect MCP servers (connectors) when customizing a plugin, using `search_mcp_registry` to search the MCP directory and `suggest_connectors` to display Connect buttons.

**When does Claude use a category's keyword list?**
The skill tells Claude to use it when earlier phases did not reveal the user's tool. Claude is then to search with the mapped keywords, present every result and ask which one the user uses. When the tool is already known, the instruction is to search for that tool alone, get its `url` and skip to the connect step.

**Which keywords cover calendars and email?**
The `calendar` category uses `google calendar` and `calendar`. The `email` category uses `gmail`, `outlook` and `email`.

**What about design and analytics tools?**
For `design-graphics` the keywords are `figma`, `sketch` and `design`. For `analytics-bi` they are `datadog`, `grafana` and `analytics`.

**How are CRM and call tools searched?**
`crm` maps to `salesforce`, `hubspot` and `crm`, while `conversation-intelligence` maps to `gong`, `chorus` and `call recording`.

**Which keywords find wikis and data warehouses?**
A `wiki-knowledge-base` search uses `notion`, `confluence`, `outline` and `wiki`. A `data-warehouse` search looks like this:

```json
{ "keywords": ["bigquery", "snowflake", "redshift"] }
```